`sandbox.network.allowUnixSockets` is a Claude Code setting holding an array of Unix socket paths that sandboxed commands may connect to on macOS. It is unset by default, so the macOS sandbox blocks every Unix socket. One path can grant broad access: allowing `/var/run/docker.sock` lets a sandboxed command control the Docker daemon. Linux and WSL2 ignore the list.

```json
{
  "sandbox": {
    "network": {
      "allowUnixSockets": ["~/.ssh-agent.sock"]
    }
  }
}
```